**Q: How do I tell Claude that one parameter of my MCP tool takes the user's file?**

Mark it as a file argument, which is a tool argument that takes a user's file. Add `x-mcp-file` to the object schema of a top-level argument in the tool's `inputSchema`. This excerpt of the root `properties` describes a PDF of up to 50 MiB and omits the file object's own `properties` and `required`, which you still need:

```json
"file": {
  "type": "object",
  "description": "A PDF of up to 50 MiB.",
  "x-mcp-file": { "accept": ["application/pdf"], "maxSize": 52428800 }
}
```

The marker belongs to the experimental `io.modelcontextprotocol/files` extension, so breaking changes are expected. Claude transfers files only for connectors that people add from the Connectors Directory, and your remote server must serve MCP revision 2026-07-28 over Streamable HTTP.